**After moving from `coordinator` to `multiagent_20261001`, my lead agent is delegating to agents I never created. Why?**

Those are inline agents. On the `multiagent_20261001` type in Claude Managed Agents (beta), `subagents.inline_agents` is on by default and lets the agent delegate to agents it defines itself, which run on the coordinator's model with all its tools. The older `coordinator` type used only its listed agents. To restore that behavior, disable inline agents under `subagents`. When dynamic workflows are on, disable them under `workflows` too, and list the same agents in `workflows.predefined_agents`, since a workflow run doesn't use the roster. In Python:

```python
multiagent = {
    "type": "multiagent_20261001",
    "subagents": {
        "type": "enabled",
        "predefined_agents": [reviewer.id, test_writer.id],
        "inline_agents": {"type": "disabled"},
    },
    "workflows": {
        "type": "enabled",
        "predefined_agents": [reviewer.id, test_writer.id],
        "inline_agents": {"type": "disabled"},
    },
}
```